**Q: Scopes for Zoom's Whiteboard MCP server?**

There are currently three, according to the zoom-mcp skill in the Zoom plugin for Claude:

- `whiteboard:write:whiteboard`
- `whiteboard:read:list_whiteboards`
- `whiteboard:read:whiteboard`

One is a write scope and two are read scopes. They come from the OAuth protected-resource metadata of the Whiteboard MCP server, which is how Zoom's hosted Model Context Protocol (MCP) surfaces advertise the scopes they support. The list is separate from the seven scopes that the Zoom MCP server's metadata currently exposes, such as `meeting:read:search`. In the plugin, Whiteboard MCP is covered by a dedicated whiteboard skill.